**I'm tidying up after making `age` keys for a self-hosted Claude Managed Agents backup. Can I delete one, or put both next to the dump?**

Do neither, because each file has a job. `cma-backup.agekey` is the private key. Lose it and the encrypted database backup can't be restored, so move it somewhere separate from your backups.

`cma-backup.agepub` is the public key, and it belongs in the directory you're working in. The backup command loads it by a relative path at the end of its pipeline:

```bash
age -r "$(cat cma-backup.agepub)" -o cma_server-<old-version>.dump.age
```

This split applies on both Kubernetes and Docker Compose. With Compose you run the backup in the old Compose directory, so the public key has to be there.